A backend engineer writing her own agent loop is unsure what to put in the request to get Anthropic's built-in screen-control tool, and whether she must tell the API her monitor's resolution. The computer-use-best-practices README in anthropics/claude-quickstarts gives the form for the first-party Claude API. The hosted declaration is the computer toolset:

```json
{"type": "computer_toolset_20260801"}
```

This is a single entry without a name. It declares one member tool for each action. No beta header is needed, and no display size is passed.

Resolution can be left out because coordinates are in screenshot pixels, and the screenshots she sends establish that frame. Coordinates work the same way under the demo's explicit `computer` tool. The demo's `loop.py` shows how to handle the toolset's calls, and she can read it as a guide for her own loop.